# Learning when a chat project was created

A report on an organization's Claude chat projects can show each project's creation time without a separate lookup, because the activity row already holds it as an RFC 3339 value like `"2019-12-27T18:11:19.117Z"`. The report should handle a missing time: a project deleted before attribution was recorded has null there. The field is `created_at`, part of each `data` row from Get Chat Project Usage, a Claude API endpoint that requires a Claude Enterprise plan and the `read:analytics` key scope.